**Code Review: `read_resource` in a Python MCP Client**

This change lets a Model Context Protocol (MCP) client read resources, meaning information that a server exposes for inclusion in prompts. It matches the pattern taught in the Claude Academy course "Introduction to Model Context Protocol".

```python
import json
from pydantic import AnyUrl

async def read_resource(self, uri: str) -> Any:
    result = await self.session().read_resource(AnyUrl(uri))
    resource = result.contents[0]

    if isinstance(resource, types.TextResourceContents):
        if resource.mimeType == "application/json":
            return json.loads(resource.text)

    return resource.text
```

**Imports.** Both added imports are used. `json` supplies `json.loads`, and `AnyUrl` comes from pydantic.

**The request line.** `result = await self.session().read_resource(AnyUrl(uri))` is the right shape. The caller's URI string is wrapped in `AnyUrl` on its way to the session, and the call is awaited inside an `async` function.

**Indexing `contents[0]`.** A reader might ask why the function keeps only one item when the server returns a `contents` list. Taking the first element is deliberate, since one resource at a time is typically all the client needs.

**The nested conditions.** JSON parsing happens only when two things are true: the item is an instance of `types.TextResourceContents`, and its `mimeType` is `application/json`. In that case the function returns the object produced by `json.loads(resource.text)`. Every other case falls through to the last line, which returns `resource.text` unparsed.

**Return type.** The `Any` annotation fits because the function returns either a parsed object or raw text. That branch on MIME type lets a single function serve structured data such as JSON as well as plain text documents.

Approved.